Priya runs developer tooling at a logistics company. She wants one small group to try Claude Code before all of engineering gets it, and she needs honest reactions to plan the rest. The Claude Code communications kit, Anthropic's set of draft rollout messages, has a pilot / early-access variant of the launch announcement for this kind of phased rollout. It goes to the pilot cohort only, under the subject "You're in the Claude Code pilot."

The email asks each pilot to use Claude Code on at least one real task that week. They then post in `#claude-code-pilot` about what worked, what was annoying, and what surprised them, and that feedback decides how the rollout reaches everyone else. The draft continues with the standard announcement's "Get running in two minutes" steps. Priya should rewrite it in her company's voice and replace bracketed placeholders such as [company].